"Visualization & AI" is the third group of MCP servers, the plugin's data source and tool connections, in the `start` skill of Anthropic's bio-research plugin. It holds two entries, both named by placeholder. `~~scientific illustration` is for creating scientific figures and diagrams. `~~AI research platform` provides AI for biology, with histopathology and drug discovery given as its areas.